`add` and `remove` are the two write methods of `client.beta().organization().telemetry_destinations().workspaces()`, a beta resource in the Anthropic Rust SDK. Calling `add(WorkspaceAddParams)` adds a workspace to a telemetry destination with `POST /v1/organizations/telemetry_destinations/{destination_id}/workspaces/{workspace_id}`, and awaiting it returns `BetaTelemetryDestinationWorkspace`. Its counterpart, `remove(WorkspaceRemoveParams)`, sends `DELETE` to that identical path and returns `BetaDeletedTelemetryDestinationWorkspace`.

```rust
// params: WorkspaceAddParams
client
    .beta()
    .organization()
    .telemetry_destinations()
    .workspaces()
    .add(params)
    .await
// returns BetaTelemetryDestinationWorkspace
```